**Why an answer ends with "[Stopped after 10 tool-use turns]"**

A reply from the Ruby chatbot in the MCP (Model Context Protocol) client tutorial, version 2026-07-28, can end with "[Stopped after 10 tool-use turns]". The line means Claude was still requesting tools when the loop ran out, and those last requests were never executed. Any text from that final response appears above the notice. When the final response asks for no tools, the notice is omitted. The limit comes from the constant `MAX_TOOL_TURNS`, checked in `process_query`.

```ruby
MAX_TOOL_TURNS = 10

if response.content.any?(Anthropic::Models::ToolUseBlock)
  final_text << "[Stopped after #{MAX_TOOL_TURNS} tool-use turns]"
end
```